**Worked example: engagement points and the note-keyword pass in lead-triage**

The lead-triage skill in Anthropic's small-business plugin gives each HubSpot lead a 0–100 composite by adding four dimensions worth 0–25 each. This example follows three hypothetical leads through the Engagement dimension, which ignores any signal older than 30 days.

- Lead A replied to an email 10 days ago and visited the site 3 days ago. A reply within 14 days is worth +15 and a visit within 7 days is worth +5, so Lead A has 20.
- Lead B opened an email 5 days ago but has never replied, despite five outreach attempts. An open within 7 days with no reply earns +8, and more than 3 attempts without a reply costs −5, leaving 3.
- Lead C last replied 40 days ago and has done nothing since. That reply is outside the window and scores 0.

Suppose the portal holds 60 leads and 40 of them have notes. The urgency dimension gives +15 when a note contains an urgency keyword, but the skill's HubSpot reference points out that note bodies are engagements and are absent from the contact property pull. A nonzero `num_notes` cannot trigger the points; the text in `hs_note_body`, reached through the contact → notes association, has to be read.

To avoid flooding the API, Claude first scores all 60 leads provisionally without the keyword signal. It then fetches notes for only the top ~25, one page per lead with the most recent first, and adds +15 wherever a keyword hits. Had fewer than 25 leads carried notes, it would fetch them for every lead with `num_notes` > 0. For leads beyond the cap, the caveats say that notes existed but were not fetched.